A disabled member of a client toolset is a member tool whose `enabled` setting is turned off in the entry's `configs`, on `computer_toolset_20260801` or `browser_toolset_20260801` in the Claude Messages API. Disabling takes the member out of the tools that Claude receives. Should Claude name that member in a call anyway, your application responds with an error `tool_result`.